During a code review, Amara notices that a teammate's script for changing workspace roles sends a header containing a date. She asks whether that line is needed and what it should say.

The script calls the Claude API's Update Workspace Member endpoint, `POST /v1/organizations/workspaces/{workspace_id}/members/{user_id}`, which sets a new workspace role for a user. The header in question is `anthropic-version`. For this endpoint it is a string and it is optional, so the request is not required to include it. Anthropic's example call for the endpoint does send it, with the value `2026-10-21`:

```bash
-H 'anthropic-version: 2026-10-21'
```

If Amara wants the script to match that example, she keeps this line next to the other two headers the example uses, `Content-Type: application/json` and `Authorization: Bearer $ANTHROPIC_API_KEY`.